**We already have hooks in settings.json for Claude Code. If I add callback hooks in my SDK app, do I have to pick one or the other?**

You can keep both, because the Claude Agent SDK runs the two kinds side by side.

Filesystem hooks are shell commands defined in `settings.json`, the same ones you configure for interactive Claude Code sessions. They load when `settingSources` (`setting_sources` in Python) includes the relevant source. For instance, `["project"]` loads the hooks in `.claude/settings.json`.

Programmatic hooks are callback functions that you hand directly to `query()`. They execute inside your application's process and can return structured decisions, such as denying a tool call with a reason. Setting `settingSources: ["project"]` and passing a `hooks` option in the same call gives the agent both sets.